Deciding where audit effort goes first is a different task from proving that code can be exploited. A ranked entry for an early-reachable code path therefore marks a priority for auditing and carries no claim of exploitability or of being a vulnerability. How severe any bugs noticed in passing may be is beside the point. Inventory items are defined this way in the Early Reachability Audit, stage 2 of attack-surface-analysis in the Claude Security plugin for Claude Code.